Raising effort for a hard turn and lowering it again afterward does not invalidate reasoning that the conversation already holds. Adjusting how thinking is configured on a later request is equally harmless on the Claude API. The check applied to replayed thinking blocks, called the preserved-thinking prefix check, compares a prefix that today excludes both fields involved: `output_config`, which includes effort, and the `thinking` configuration.